Three separate questions can be asked about any piece of work done with an AI. Is the output of good quality? How did the AI go about the task? How did it behave while you were interacting with it? In the AI Fluency framework, taught in Claude Academy's AI Fluency Framework Foundations course, these correspond in order to Product Discernment, Process Discernment and Performance Discernment, the three types that make up the competency of Discernment.